**Anthropic's base palette is just pure black text on pure white, right?**

No. The `brand-guidelines` skill, a set of custom instructions for Claude printed in Anthropic's November 19, 2025 article "How to create Skills", lists four main brand colors, and none of them is pure black or pure white:

| Name | Hex code | Use |
|---|---|---|
| Dark | `#141413` | Primary text and dark backgrounds |
| Light | `#faf9f5` | Light backgrounds and text on dark |
| Mid Gray | `#b0aea5` | Secondary elements |
| Light Gray | `#e8e6dc` | Subtle backgrounds |

Dark and Light each serve as both a text color and a background color. The two grays cover secondary elements and subtle backgrounds.